Cancelling work happens at two moments in the TypeScript reference custom tool loop for Claude Managed Agents (beta): when a step drops out of the needed set, and when the loop finishes.

```typescript
for (const [key, task] of tasks) {
  if (!steps.has(key)) task.abort();
}
// after the loop ends
for (const task of tasks.values()) task.abort();
```

Errors from aborted tasks are ignored, whereas any other task error calls `process.exit(1)`. The developer's `approvedByUser` and `callTool` should honor the signal, which `events.send` and the retry sleep receive as well. Each step, keyed `${step.name} ${call.id}`, owns one `AbortController`.